Rafael, a podcast producer who codes on weekends, has built two LlamaIndex indices over his episode transcripts: one for overviews and one for finding exact moments. He now has to make each of them answer questions and is unsure which options each needs.

An index becomes queryable through `as_query_engine()`, which returns a query engine. The Claude Cookbook notebook "RouterQuery engine" (March 1, 2024), in Python with Claude Opus 5.5, configures its two engines differently:

```python
summary_query_engine = summary_index.as_query_engine(
    response_mode="tree_summarize",
    use_async=True,
)
vector_query_engine = vector_index.as_query_engine()
```

Here `summary_index` is a `SummaryIndex` and receives `response_mode="tree_summarize"` with `use_async=True`. The `vector_index` is a `VectorStoreIndex` and receives no arguments. If Rafael works in Jupyter, async queries also call for `nest_asyncio.apply()`, a step that is necessary only in a Jupyter notebook.